**I fixed a wrong tunnel domain in my config. Is there one procedure for deploying it?**

There are two, and you follow only one of them. For an MCP tunnel in Claude Enterprise, the way you deploy a corrected domain or tunnel ID depends on where the server certificate comes from. One path covers installs that use your own server certificate. The other covers installs whose server certificate is issued by the setup component, the part of the install that stores the tunnel domain and ID at its first run.

Work out which kind you have, complete those steps alone, and then test the tunnel with a tool call. For a research preview tunnel in claude.ai, these procedures apply only on release 3.0.0 or later.